`_meta` is the request metadata of the Model Context Protocol (MCP). Under specification version 2026-07-28, every request MUST include the required `_meta` fields, and this applies to the prompt requests `prompts/list` and `prompts/get` as it does to any other request. The metadata comprises these keys:

```
io.modelcontextprotocol/protocolVersion
io.modelcontextprotocol/clientInfo
io.modelcontextprotocol/clientCapabilities
```

Example prompt requests in the MCP specification leave `_meta` out for brevity, so a real request needs the required fields added.